Sheet-music arrangements from a Claude agent need to land on a choir director's disk. The developer already has the list of the session's files and wants a safe way to save each one.

In the C# SDK, output files from a Claude Managed Agents (beta) session are listed through `client.Beta.Files` and downloaded through `client.Files`:

```csharp
var outDir = Directory.CreateDirectory(Path.Combine("session_files", session.ID));
var files = await client.Beta.Files.List(new() { ScopeID = session.ID, Betas = ["managed-agents-2026-04-01"] });
await foreach (var file in files.Paginate())
{
    if (file.Downloadable != true) continue;
    using var download = await client.Files.Download(file.ID);
    await using var target = File.Create(Path.Combine(outDir.FullName, file.ID));
    await (await download.ReadAsStream()).CopyToAsync(target);
}
```

The loop skips any file where `file.Downloadable != true`, then copies each download's stream into a local file. The local path uses `file.ID` rather than `file.Filename`, because the agent or the uploader chose the filename. This saves what the agent wrote to `/mnt/session/outputs/`.